**Q: Am I right that financial firms usually run several Claude products rather than picking one? If so, which does what?**

You are, by Anthropic's account. Its guide "Claude for the financial industry" says most financial services firms run more than one Claude product, and it matches each to a kind of work:

- Claude is for chat and research.
- Claude Cowork is for project-level work across files and apps.
- Claude Code is for quantitative and engineering teams.
- Claude for Microsoft 365 is for the hours spent in Excel, PowerPoint, and Word.
- The Claude Platform and Claude Managed Agents are for building and deploying custom applications on Claude.